Before letting a self-hosted Claude Managed Agents server halt agents for you, look at what its daily session reviews report. Claude Haiku 5.5, which performs the reviews, can flag a session by mistake, and pausing an agent stops whatever sessions it has running. Reading risk detection findings for your own agents therefore comes ahead of enabling automatic pause.